**Q: I'm setting up the regulatory-legal plugin from Anthropic's claude-for-legal repository. Which part of the setup interview decides how many alerts I get?**

That is Part 2 of `/regulatory-legal:cold-start-interview`, which the skill labels "the key question" and budgets at 3-4 minutes. It sets your materiality threshold, the filter that decides whether a new regulatory development reaches you immediately, appears in the weekly digest, or doesn't show up at all. Two components read that threshold: the `/regulatory-legal:reg-feed-watcher` skill and the `reg-change-monitor` agent. The skill is blunt about the cost of a poor answer here: "Wrong calibration here = noisy digests you stop reading."